Section 10.1.7, Clinical Monitoring, is part of the NIH/FDA Phase 2 and 3 clinical trial protocol template bundled with the clinical-trial-protocol skill in Anthropic's healthcare GitHub repository. It gives three reasons for site monitoring. The rights and well-being of trial participants must be protected. Reported trial data must be accurate, complete and verifiable. The conduct of the trial must comply with the currently approved protocol and any amendments, with International Conference on Harmonisation Good Clinical Practice (ICH GCP), and with applicable regulatory requirements.